**I'm new to Agent Skills on the Claude API and copied the line below from a Python example. It's three fields and I don't really understand any of them. What am I setting?**

```python
container={"skills": [{"type": "anthropic", "skill_id": "pptx", "version": "latest"}]}
```

Each entry in the `container.skills` list of a Messages API request describes one Skill, a packaged capability that Claude is allowed to use. The three fields answer three questions:

- `type` says who manages the Skill. The value `"anthropic"` marks it as Anthropic-managed.
- `skill_id` says which Skill you want. Here `"pptx"` is the identifier of the PowerPoint Skill, which creates and edits presentations.
- `version` says which release to use, and `"latest"` picks the one published most recently.

Your line therefore lets Claude use the newest version of Anthropic's PowerPoint Skill.